### Letting a host pass its own restrictions to Claude Code sessions

Some hosts need the Claude Code sessions they launch to obey restrictions of their own even when administrators have deployed managed settings. Claude Desktop handing over a gateway's egress allowlist is one such case. The host's settings can be layered under the admin tier and filtered so that restrictive keys survive. One caution: without the `allowManaged*Only` locks, permission allow rules and sandbox allowlists from the host get through the filter as well. The managed-settings.json entry that turns this on is the `"merge"` value of `parentSettingsBehavior`:

```json
{ "parentSettingsBehavior": "merge" }
```